A fourth-grade teacher dislikes handouts headed with abbreviations from staff meetings that her nine-year-olds have never heard. She wants to know what wording her students will see above their writing boxes.

Anthropic's `k12-lesson-differentiation` skill tells Claude never to label anything "CER" or "sensemaking" on a printed science worksheet, because those are teacher terms. It gives replacements for both. Organizer labels spell out the words and read "Claim / Evidence / Reasoning". The sensemaking frame, the one that begins "I thought ____ but I observed ____", is introduced as "Check your thinking".

The rule concerns the printed student page. The teacher's lesson plan template still uses "CER", for example in its learner-needs line. The skill points to `references/output.md`, under Student-facing language, for this guidance.